Tomás, a consultant documenting a client's AI setup, has catalogued the meeting-related tools for transcripts, search and sharing. He wants to be sure he has the rest, and to spot which entry relates to the assistant that handles bigger jobs.

The Fireflies connector for Claude also lists these tools:

```
fireflies_get_user
fireflies_get_usergroups
fireflies_get_user_contacts
fireflies_list_channels
fireflies_get_channel
fireflies_get_rule_executions
fred_session_create
```

The first six carry the `fireflies_` prefix, like nearly every other tool in the connector. The exception is `fred_session_create`, the one listed tool whose name begins with `fred_`. Fred is the Fireflies AI assistant that comes with the connector and that Claude can hand bigger jobs to. Tomás should record that using Fred requires keeping the Fred permissions checked when connecting, and that Fred sessions can use the user's AI credits.